While replacing forced tool calls for Claude Opus 5.6, the developer of a library-catalog assistant is tempted to loop over all the tools and mark each one strict. Some of their schemas contain nested objects and home-grown keywords left by an internal form builder.

Strict tool use should be applied selectively. On Claude Opus 5.6, `strict: true` belongs only on custom tools whose `input_schema` fits the JSON Schema limitations. One such limitation is that every object must set `additionalProperties: false`, so the nested ones need it too. The field is `inputSchema` in the Java and PHP SDKs and `InputSchema` in C# and Go.

Two more jobs come with strict tools. The developer removes nonstandard schema keywords, such as the form builder's leftovers, and handles output that fails the schema. Such a response can carry the stop reason `schema_enforcement_failed`, while Amazon Bedrock returns an error instead.